# Worked example: sizing a PDF-heavy request to Claude on Amazon Bedrock

A developer is building a tool that sends several equipment manuals, as PDFs, to Claude on Amazon Bedrock's `bedrock-runtime` endpoint and asks questions across them. Three questions decide whether a request fits.

**Which API carries the PDFs?** The team already uses Bedrock's Converse API, and it can stay there. Converse and InvokeModel, the two APIs on this endpoint, both offer PDF support.

**How many tokens can the model hold?** The context window on `bedrock-runtime` depends on the model:

| Model | Context window |
|---|---|
| Claude 4.6 and later models | 1M tokens |
| Claude Opus 4.5 | 200k tokens |
| Claude Opus 4.1 | 200k tokens |
| Claude Sonnet 4.5 | 200k tokens |
| Claude Haiku 4.5 | 200k tokens |

The tool currently runs on Claude Sonnet 4.5, so 200k tokens is its ceiling. Switching to a Claude 4.6 or later model would make the window five times larger.

**How many bytes can the request carry?** Bedrock caps a request payload at 20 MB, a limit separate from the token count. Suppose the assembled request with all the manuals measures 26 MB. It exceeds the cap by 6 MB, and a 1M-token window does not change that. Large documents, or a great many images, can hit the payload cap while tokens remain to spare.

The developer therefore measures each request's size before sending it and includes fewer manuals whenever the total would pass 20 MB.